**`gateway.replicaCount`: default value and when to change it**

`gateway.replicaCount` has a default of 2 in the Helm chart for Claude Enterprise MCP tunnels, and each resulting pod is one tunnel client. A tunnel allows at most three tunnel clients across all installs, so the default can't stay in place on two clusters at once. Decide the value for every cluster before you add a new one. Where an existing cluster's value changes, apply that change in the cluster too.